Node.js is installed in versions 22 and 24 in the cloud sandboxes of Claude Managed Agents (beta). The `node` command runs version 22, the default. Version 24 becomes active in the current shell after `source use-node-24`. Four package managers are available for it: npm, Yarn, pnpm and Bun.

```bash
node app.js          # Node.js 22
source use-node-24
node app.js          # Node.js 24, in this shell
```